**Letting Claude skip the search for a connector tool**

Claude can sometimes go straight to a connector tool, such as a calendar search in a linked service, with no lookup beforehand. This happens only in some chats; in others the search for a connector's tools still takes place. The price is space, because loaded tools reduce what remains for messages and files. The setting that produces this behavior on claude.ai and in the Claude desktop app is in **Settings > Capabilities**: under **Connectors in new chats**, it is the option named **At the start of every chat**.